Logging the ID of a reply is still possible when the reply failed validation. The Anthropic Rust SDK, in beta, checks each Claude API response against its type and reports a mismatch as `CallError::Decode(error)`. A valid `Message` exposes its ID as the field `message.id`, but the mismatched response is read per field with methods that can fail, such as `message.id()?`. Access to it comes from `if let Some(message) = error.unvalidated::<Message>()`, which unwraps the `Option` that `unvalidated()` returns.